**A five-stage route into the Zoom Video SDK for Linux**

Newcomers to the Zoom Video SDK for Linux get a recommended order of study from the video-sdk/linux skill in the partner-built Zoom plugin for Claude.

**Stage 1: the architecture pattern.** The skill starts with its universal three-step formula, Singleton → Delegate → Subscribe. The developer obtains a singleton (the SDK, helpers, session or users), implements a delegate that holds the event callbacks, and then subscribes and uses the feature. The skill says this formula applies to any feature.

**Stage 2: Linux specifics.** Next comes the fact that Linux works with raw data only and has no Canvas API.

**Stage 3: session join.** The developer then implements the JWT and the code that joins a session.

**Stage 4: environment.** Two things are configured here: PulseAudio and the Qt5 libraries bundled with the SDK. PulseAudio is mandatory for the SDK's raw audio functions, and the skill identifies it as the most common issue. The fix is to run `sudo apt install -y pulseaudio`, create the directory with `mkdir -p ~/.config`, and give `~/.config/zoomus.conf` these contents:

```
[General]
system.audio.type=default
```

**Stage 5: features.** The last stage is implementing features.

The skill also lists three sample repositories, each suited to a different goal:

| Goal | Repository |
|---|---|
| Raw audio/video capture | zoom/videosdk-linux-raw-recording-sample |
| Qt6 UI integration | tanchunsiong/videosdk-linux-qt-quickstart |
| GTK3 UI integration | tanchunsiong/videosdk-linux-gtk-quickstart |